Wide model coverage does not imply Managed Agents coverage for mid-conversation system messages, the system instructions added after a Claude conversation begins. Two platforms list the feature on the same 13 models (three Fable, three Mythos, four Opus, two Sonnet and Claude Haiku 5.5) yet name only the Messages API, where a `role: "system"` message is appended to `messages`. Managed Agents, which uses a `system.message` event, is not listed for either. The platforms are Claude Models on Google Cloud (Google managed) and Microsoft Foundry (hosted on Anthropic).